"Why did my old conversation come back on a different model?" Kofi asked his platform team, whose Claude Code traffic goes through Amazon Bedrock. He had reopened it with `claude --resume` and expected nothing to change.

A resumed Claude Code session usually keeps its saved model, but in some cases it follows the normal model priority order instead. Kofi's case is one of them: his provider uses provider-specific deployment IDs rather than Anthropic model IDs, which is true of Amazon Bedrock, Google Cloud's Agent Platform, and Microsoft Foundry.

Other triggers produce the same result:

* An alias variable such as `ANTHROPIC_DEFAULT_OPUS_MODEL` is set, or `ANTHROPIC_DEFAULT_MODEL` is set under the conditions where it applies.
* The saved model has been retired.
* The `availableModels` allowlist, which administrators use to restrict models, excludes the saved model.

Kofi can choose the model himself by passing `--model` or setting `ANTHROPIC_MODEL` when resuming.